With `fallbacks: "default"`, the Claude API's server-side fallback beta skips models later than Claude 5.5 when the request has a schema and the requested model is Claude 5.5 or earlier, so the refusal can stand. A later model is reached only when you list it in `fallbacks`. Its attempt follows that model's rules and in rare cases stops with `schema_enforcement_failed`. Listing a later model while the request has a strict server tool other than code execution makes the API return a 400 error.